While reviewing a pull request, a platform engineer at a game studio, Kwame, notices that the block reading a stored document lists no beta flag. He wonders whether the request will go out without the header value it needs.

It will not be missing. The `anthropic_beta_memory` data source in the Anthropic Terraform provider (public beta), which reads a text document held in a memory store, always sends `agent-memory-2026-07-22` in the `anthropic-beta` header. Nobody has to add it. The optional `betas` argument, a List of String, is for extra values: whatever it lists is sent in addition to `agent-memory-2026-07-22` and to any `betas` set on the provider itself. Kwame can approve the block as written, and his colleagues only need `betas` on this data source when they want further header values.